Slide decks and PDF pages captured as screenshots carry information in their tables and figures as well as their words. An earlier Voyage AI by MongoDB multimodal model vectorizes such content-rich images interleaved with text, working within 32,000 tokens of context and always returning 1024-dimensional vectors. The method for it is `multimodal_embed()`, which takes the place of the text method `embed()`. The model is `voyage-multimodal-3`, the generation that precedes `voyage-multimodal-3.5`.